**Finding a flagged message's content before the Safety Case deadline**

Seven days is the time you have to respond to a Safety Case, even if reads of a flagged message through the Safety Cases API keep failing. Two fallbacks remain. Your own logs are the one to use if there's no Transcript. A workspace with a Case bucket should first search that bucket for the message's Transcript, following the location that the Safety Case file gives in `transcripts[].object_key`.